Zero Data Retention (ZDR) for Claude Code on Claude for Enterprise does not extend to chat or to Cowork, even in an organization where ZDR is enabled. Chat conversations are excluded on claude.ai, in Claude Desktop, and in the Claude mobile apps. Cowork sessions are excluded as well. Both follow standard data retention policies instead of ZDR.